A market research company is moving its report summarizer from a model older than Claude Opus 4.7 to Claude Opus 5.5. The app sends a report only when it measures under 200,000 tokens. Samira updated the model name in the call that sends messages and was about to ship.

One more change is needed. The size check uses token counting in the Claude API, and its result is right only for the model named in that call, so the Python counting call must switch too:

```python
count = client.messages.count_tokens(model="claude-opus-5-5", messages=messages)
```

Every request then gets counted with the new model. Claude Opus 4.7 and later models can split the same text into up to about 35 percent more tokens than earlier models, so a report that counted 160,000 tokens before could reach about 216,000 and now be over the app's 200,000 limit.